**Q: To save time I want to switch on prompt caching, lower effort and parallel tool calls all at once in my Claude API agent and measure the lot. Bad idea?**

You'd get one number and no way to tell which change produced it. Work in two stages. First, measure each change alone against the current setup. Then combine only the ones that helped and measure that combination, because the effects of latency changes don't simply add, and summing the individual gains won't give you the real total.

When many levers compete, or when model and effort are both in play, a search over configurations is worth considering. Lower effort trades capability directly, so check quality on the eval at both stages.